**Our network is known for closing quiet connections. Before I write my own keep-alive logic around the Claude client in Java, does the SDK already do anything?**

It does. The Anthropic Java SDK periodically pings the Claude API to keep the connection alive. The purpose is the situation you describe: some networks drop idle connections after a period of time, which can make a long request fail or time out with no response from Anthropic.

The pings reduce the impact of those networks, and the advice for long requests still applies alongside them. Avoid setting a large `maxTokens` value without streaming, and consider streaming for requests that run longer.